**How to get connector options for an unsupported system in Claude for Manufacturing**

The Claude for Manufacturing plugin works with four connectors: Microsoft 365, Oracle NetSuite, Infor M3 and Autodesk Fusion. A plant that runs another ERP, CAD, maintenance or document system can learn its options through the plugin's `onboarding` skill.

**Name the system in Step 1.** Step 12, Connector options, covers every system named there that is not one of the four.

**Continue past the gaps list.** Step 12 runs a single time, after the list of missing items has been produced.

**Let the checks run in order.** For each system the skill directs Claude to:

1. look at the registry row first;
2. search for a vendor-published MCP, using only the vendor's domain or the vendor's docs;
3. give the registry's access tier and what the `custom-connector` skill would need.

Web search may not be available. In that case Claude is to say so and give the line "not in our registry — check your vendor's docs".

**Read the table.** The result is one table, laid out as *System · What exists · Route · Next step*, and `reference/connector-options.md` holds the procedure behind it.

**Choose a route yourself.** Onboarding stops at reporting. It does not describe setup steps for these systems, try a connection or take a credential, and the owner always initiates connector auth. Once the plant has chosen, `custom-connector` does the work.

**Postpone if needed.** Answering "later" closes the step. Each system is then kept on the gaps list with the label "connector options not reviewed".